Terraform asks for a value that identifies the company's Claude account, and a new hire at a concert-ticketing startup is about to type in the company's name.

What the Anthropic Terraform provider (`anthropics/anthropic`, in beta) wants for `organization_id` on the Claude API is a UUID. There are two places to read it. In a browser, the Claude Console shows it on the Organization settings page. At a terminal, the Anthropic CLI, `ant`, displays it once the user has logged in:

```sh
ant auth login
ant auth status
```

Because only the provider block sets `organization_id`, the UUID goes in through a declared variable. The new hire exports it as `TF_VAR_organization_id`, and the block reads it with `organization_id = var.organization_id`.